**Decision guide: which of Anthropic's data statements applies to your account?**

Anthropic describes its data practices differently for commercial and consumer products, so identify your product before relying on any statement.

**1. Is the account on Claude Free, Pro or Max?**
These are consumer products. Running Claude Code from one of these accounts doesn't move it out of the consumer group. Anthropic's explanation of Controller and Processor roles for commercial products doesn't cover these plans, which are addressed separately. The steps below don't apply.

**2. Is it Claude for Work or the Anthropic API?**
Both are commercial products. Anthropic does not use the data you share through them to train its models. There is one exception: a customer that chooses to participate in Anthropic's Development Partner Program.

**3. Is it specifically Claude for Work, meaning a Team or Enterprise plan?**
In that case Anthropic is a "Processor", which means it handles the data submitted by the customer's Users on behalf of the customer, the organization that created the account. Control over the Users' data stays with that organization. Anthropic's part is limited to processing the data to provide the service for the customer, according to their agreement.

**4. Are you a User on a Team or Enterprise plan with a question about how you may use Claude?**
Consult your organization's administrators about Claude usage policies.

Two people can get different results from this guide. A developer who uses Claude Code through a personal Max account stops at step 1, while a colleague who chats with Claude on the company's Team plan goes through steps 2, 3 and 4.